Reading `anthropic-workspace-id`, `anthropic-organization-id` or another header from a Claude API response works the same way in all Anthropic SDKs but one. The Ruby SDK relies on middleware for this. Everywhere else the tool is the SDK's raw-response accessor, whose name changes by language. Rust developers, for instance, call `.with_response()`, TypeScript developers call `.withResponse()`, and Python developers use `with_raw_response`.